**A file path and a short preview in place of Claude Code hook text**

If a long string from a Claude Code hook shows up as a file path and a preview of at most 2,000 characters from its beginning, the full text was written to a file in the session directory. Claude receives no request from Claude Code to open that file, which means essential instructions past the preview may never be seen. This replacement happens, for everything except `PreCompact` stdout, when a hook's output string passes the 10,000-character cap.